"Beyond Standard Prompting" is the title of the appendix to Anthropic's Prompt Engineering Interactive Tutorial, a course on prompting Claude in the anthropics/courses GitHub repository. It follows the 9 chapters and is described as containing even more advanced methods. Three topics are listed in it, in this order: Chaining Prompts, Tool Use, and Search & Retrieval.